**Q: How do I connect Jira for the product-legal plugin, and what do I gain by doing it?**

The cold-start-interview skill of the product-legal plugin, in Anthropic's anthropics/claude-for-legal repository, uses Jira as its example of how to connect a tracker. In Claude Cowork, the path is Settings → Connectors → Add → Jira → sign in. In Claude Code, you add the Jira MCP to your config or use `/mcp`. The gain is automation: with Jira connected, the launch-watcher agent can pull tickets automatically. The plugin still works if you skip it, but you will paste PRDs (product requirements documents) and review docs in directly.